**Code review: a follow-up turn that drops Claude's reasoning**

The change under review continues a Claude Opus 5.6 conversation through the Messages API with the Python SDK. `first` is the earlier response, produced with thinking, the reasoning Claude does before it answers.

```python
answer = "".join(b.text for b in first.content if b.type == "text")
messages.append({"role": "assistant", "content": answer})
```

**Comment 1: the filter discards blocks.** A response with thinking can hold more than text. It may include thinking blocks and redacted thinking blocks, which come with summaries and signatures, can be streamed, and can go back to Claude in a later request. Keeping only text loses the earlier reasoning. Append the whole content, unchanged, empty blocks included:

```python
messages.append({"role": "assistant", "content": first.content})
messages.append({"role": "user", "content": "What if the coupon is $30?"})

second = client.messages.create(
    model="claude-opus-5-6",
    max_tokens=16000,
    thinking={"type": "adaptive"},
    messages=messages,
)
```

**Comment 2: watch for history edits.** Returned blocks pass through checks known as preserved thinking, which decide whether Claude can use the thinking blocks sent back from earlier turns. Changing the system prompt, the tools, or earlier messages can invalidate later thinking blocks, so any code that rewrites history deserves a look.

**Comment 3: account for context.** Thinking takes up room in the context window. Which earlier thinking blocks are kept differs from one Claude model to another, so a context estimate made for `claude-opus-5-6` should be revisited if the model ID changes.